"It only touches webpages, so it should be fast and safe," a product manager said of a planned agent that compares hotel reviews for a wedding-planning app. The engineer had chosen the browser use tool (`browser_toolset_20260801`), which suits tasks that stay inside webpages and require acting on them, with Claude working in a browser that the app runs.

The choice of tool was sound, but the assumption was not. Three general agent limitations of the computer use tool, which controls a whole desktop, carry over to browser use: latency, vision accuracy and prompt-injection risk. The last one matters on review sites, because everything a page supplies is untrusted input and Claude's actions there can have real effects. The engineer should plan for delay in the user experience, allow for misreads of screenshots, and review the computer use tool's limitations before launch.